**Q: What changed for MCP servers in Claude Code during July 2025? I mostly care about variables in config and seeing whether a server is healthy.**

Both of your concerns were addressed that month, with a third addition in between. Claude Code 1.0.48 (July 10, 2025) added support for expanding variables in MCP server configuration. Version 1.0.52 (July 18, 2025) added support for MCP server instructions. Version 1.0.58 (July 23, 2025) improved the server health status display in this command:

```bash
claude mcp list
```

For variable expansion, 1.0.48 is the minimum version. To have variables, server instructions and the improved health display together, you need 1.0.58 or later.